Kenji, a platform engineer, supports a team that uses Claude through Vertex. He wants the model menu in Claude Code to show the few models the team actually uses, in his chosen order and with names people recognize.

The `modelPicker` setting, added in Claude Code 2.1.243, does this. It curates the `/model` picker with an ordered, labeled list of models. Entries may use any id spelling, including Vertex and Bedrock ids, so Kenji can list models by the Vertex ids his team already has.

He also chooses how his list relates to the defaults. The list can be appended to the built-in lineup, so the usual models stay and his entries are added, or it can replace the built-in lineup, so the picker shows only what he listed.